In a fitness coaching app, a crash report points to a line that merely reads a field of Claude's reply, well after the request itself finished without complaint. The C# developer expected any problem with the reply to surface at the call.

This matches how the Anthropic C# SDK treats unexpected data. In rare cases the Claude API might return a response that doesn't match the expected type. By default the SDK throws nothing on receiving it. `AnthropicInvalidDataException` appears only when code directly accesses the property concerned.

```csharp
var message = await client.Messages.Create(parameters); // no throw for a type mismatch
var content = message.Content; // throws here if this property is mismatched
```

So error handling wrapped only around `Create` misses this exception under the default settings. The developer can extend the handler to cover the property reads, or call `message.Validate()` to check the response upfront.